**Q: We built a model from a customer's emailed specs and our senior estimator approved it at Gate 3. That upgrades it to a firm quote in claude-for-manufacturing, doesn't it?**

It doesn't. Under the plugin's geometry estimate contract, when `geometry_path` is `A` (text specs, no drawing) or `origin` is `built_from_text`, `quote-build` degrades and produces "A ROM, never a firm quote". A yes from the estimator at Gate 3 does not make it firm, and neither does an override.

The two documents name it differently. On the internal sheet it is labelled ROM. On the customer document it is called a budgetary estimate, and that document says nothing about how it was estimated.